**Q: How much of Rohlik's yearly supplier negotiation did Duvo automate?**

A: Approximately 80% of the process, according to Anthropic's case study on Duvo, a startup that builds procurement and supply chain agents on Claude. The automated share runs from preparation through contract generation to ERP write-back, meaning the step where results are recorded in the company's enterprise resource planning system. The case study also reports a time saving for the online grocer: annual supplier negotiations at Rohlik Group were shortened by one month.